Managing user profiles is the part of the Claude API feature that continues after setup. A user profile represents one end customer, a customer who uses Claude through your product or platform. Two situations call for management: an end customer's details change, or Anthropic restricts or bans one of your user profiles. The guidance titled "Manage user profiles" is the path to follow in both cases.